Conversation replay, sending a stored Messages API conversation back to Claude Haiku 5.5, should go through the account that produced it. Code that replays saved conversations through a different account has to change during migration, since thinking blocks should be replayed through their producing account. A related rule covers routers and fallbacks that move a conversation between models: they keep sending the whole history, and some of those switches drop the conversation's reasoning.